**Running breakdown-diagnosis from an export: what goes and what stays**

The `breakdown-diagnosis` skill in the Claude for Manufacturing plugin (GitHub repository anthropics/claude-plugins-official) ranks the likely causes of a machine failure. Its maintenance data can come from a computerized maintenance management system (CMMS), the software that holds a plant's assets, work orders and preventive maintenance (PM) schedules. The skill regards having no live CMMS connector as the default, because Limble and other CMMS systems are added through `custom-connector`. It calls itself the skill most affected by that absence. With neither Limble nor any other CMMS connected, it reads the maintenance export.

The skill sorts the consequences into three groups.

- **Lost.** Three inputs disappear: live asset records, open maintenance work orders, and the current PM plan.
- **Kept.** Maintenance history survives, and with it the free-text close-out notes that technicians write when they finish a job. Those notes are a field on the work order record, so they export cleanly. The skill rates them as its highest-value input and concludes that its core reasoning is intact on export data.
- **Changed.** The real difference, according to the skill, is freshness. A breakdown happens in real time, and a nightly export does not. For a machine that went down twenty minutes ago, the most recent tickets, which are often the most relevant ones, are not in the data yet.

That third group comes with an instruction to Claude: state that recent tickets may be absent rather than let the history look current. A technician reading the diagnosis then knows that the record behind it may lack the latest work on the asset.